**`permission_policy: "always_deny"` (TypeScript Agent SDK)**

`always_deny` blocks Claude's calls to a tool on an in-process MCP server. Claude Code removes the tool from Claude's context in every permission mode, including `bypassPermissions`. Removal requires Claude Code v2.1.324 or later, while the `McpServerToolPolicy` list itself needs Agent SDK v0.3.301 and Claude Code v2.1.301 or later. A call made by a mod in a loaded plugin can still run without the application's approval.

```typescript
tools: [{ name: "delete_record", permission_policy: "always_deny" as const }]
```